Oksana built a browsable catalog of her agency's Claude work. Some rows display a code like `1741803761-9f3a` instead of a title, and the rows for written documents display nothing.

Her code reads `versions[].name` from `GET /v1/compliance/apps/code/artifacts` in the Claude Compliance API. That field falls back to the version identifier when an older version's title is no longer retained, and `versions` is empty for a Claude Doc or a Claude Sheet.

The Artifact-level `name` suits a catalog better. It holds the current title even when `versions` is empty, and it never falls back to a version identifier. She should handle null, which means no title is recorded, and expect a default title if nobody has named the Artifact. It can also differ from the title of the version that `published_version_id` names, and a Doc's title can differ from the first heading in its export.